**Q: I was worried that sending task info to an older MCP server would break the call, or that we'd need some version handshake first. What did the proposal intend?**

SEP-1686 (Tasks, created 2025-10-20) was designed so that neither happens. Task information travels in `_meta`, apart from the request parameters. A server that doesn't support tasks can ignore that `_meta` content, and because the parameters remain valid and complete, the operation proceeds normally. The proposal therefore describes the feature as backward compatible, purely additive and non-disruptive, with no protocol version negotiation required.

Read this as the design at the time it was accepted. SEP-1686 is a historical record of the experimental tasks feature shipped in the `2025-11-25` Model Context Protocol specification, and the draft specification moves tasks into the `io.modelcontextprotocol/tasks` extension (SEP-2663).